**Q: Can I make Claude halt at a custom string like "END" when I call it via `LanguageModelSession`?**

Not through that route. The feature you are describing is stop sequences, a Messages API capability, and the Claude for Foundation Models Swift package does not offer it. The package is a beta integration that makes Claude available through Apple's Foundation Models framework, and it carries only what Apple's provider protocol can express. Stop sequences have no representation in that protocol, so there is no place to set them. A request that depends on a stop sequence needs direct Messages API access, which Anthropic's Client SDKs provide in other languages.